**Q: Our DBA normally creates the tables herself and gives apps a role that can only read and write rows. Will that work for the Claude apps gateway?**

No, a role limited to reading and writing rows isn't enough. The Claude apps gateway runs its own schema migrations against its PostgreSQL database, and it does so both at boot and on upgrade. The role it connects with, the one in `store.postgres_url` in `gateway.yaml`, therefore needs rights to create tables and to alter tables on the target schema. Ask your DBA to grant both, and to leave them in place after the first start, because migrations also run when you upgrade the gateway.